**Q: I've built several Zoom REST integrations with OAuth. I assume the AI Services endpoints use the same OAuth flow, right?**

No, AI Services is an exception. According to the "Zoom AI Services API" reference in the Zoom plugin, a partner-built Claude plugin in Anthropic's knowledge-work-plugins repository, this API authenticates with a Build-platform JWT (JSON Web Token). The reference notes that this differs from the standard OAuth-centric paths used in most Zoom REST API product areas. Your OAuth experience therefore reflects the usual pattern, but not the one that the plugin documents for the Scribe endpoints under `/aiservices/scribe`. For authentication details, the reference points to a neighbouring file in the plugin, `authentication.md`.